# Legacy Claude artifacts and Artifacts tab pages: Escape exceptions

Legacy artifacts in Claude are the ones with controls at the top of the panel to view the code, copy the content, or download it. They don't have the Escape route out of the artifact's content, the route that in new artifacts leads step by step to the artifact panel. A second exception concerns the Artifacts tab: an artifact opened from there appears on its own page, so there is no panel to close.